**Decision guide: which MCP server type should a Claude Code plugin use?**

The plugin-dev toolkit in anthropics/claude-plugins-official includes a reference on Model Context Protocol (MCP) server types. Its recommendations can be worked through as four questions.

*Does the server run locally or ship with the plugin?* Choose stdio (standard input/output). It is recommended for local tools and custom servers, for work with file systems or local databases, for distributing the server together with the plugin, and when the lowest latency is needed.

*Is it a hosted service, or does it need OAuth?* Choose SSE (server-sent events). The reference recommends it for hosted services, OAuth authentication, official MCP servers such as Asana and GitHub, and cases where automatic reconnection is wanted.

*Is it a REST API with a simple request/response pattern?* Choose HTTP, which is also the recommendation for stateless interactions and token-based auth. REST API backends, internal services, microservices and serverless functions are its listed use cases.

*Must data flow both ways in real time?* Choose WebSocket. The reference points to it for real-time updates, collaborative features, bi-directional streaming and situations where low latency is critical. Its examples are real-time data streaming, live updates and notifications, collaborative editing, low-latency tool calls, and push notifications sent from the server.

Latency appears under two answers. The stdio recommendation is for the lowest latency, while WebSocket is recommended when low latency is critical.